**Q: Are the `slch_` and `slws_` IDs in the Claude Tag API permanent? One of ours started returning 404.**

They can change. In the Claude Tag API (beta, for Claude Enterprise organizations only), a `slch_` ID identifies a Slack channel and a `slws_` ID identifies a Slack workspace. Only two events change one:

- **Removal:** the channel or workspace is removed and then set up again.
- **Replacement:** someone sets a channel up again in claude.ai while read-only mode is off, which can replace the channel's record.

After either event, the old ID returns `404`. An ID change is one possible cause of your error, but it isn't the only one. A channel or workspace that your organization doesn't own returns the same `404` as one that doesn't exist.